**The `@mcp.tool()` decorator**

`@mcp.tool()` turns a Python function into a tool that an MCP server offers to Claude. In version 2 of the MCP Python SDK it goes on the line directly above the function, where `mcp` is the server variable, and it can take annotations:

```python
from datetime import date
from typing import Any

from mcp.server import MCPServer
from mcp.types import ToolAnnotations

mcp = MCPServer("rooms")

@mcp.tool(annotations=ToolAnnotations(read_only_hint=True))
async def find_available_rooms(
    day: date, hour: int, people: int = 1
) -> dict[str, Any]:
    """Find rooms that are available for one hour and seat enough people."""
```

Only the top of the function appears here; the remainder would call the booking API and return the available rooms.